"If you're seeing [symptom], this article explains how to fix it." is the prescribed first line of a troubleshooting article, and "This guide shows you how to [accomplish X]." is the first line of a how-to. Each restates the customer's problem or task in plain words before anything else appears. These patterns belong to the opening sentence formula, a part of the searchability guidance that Claude follows when it runs `/kb-article`, the knowledge base authoring skill of the customer-support plugin in Anthropic's knowledge-work-plugins repository.